Seven days is the default idle limit after which self-hosted Claude Managed Agents on Docker Compose deletes a session's `/workspace` files, so an `.env` file that says nothing about it does not disable idle cleanup. A rollback needs cleanup off in both releases. Note whatever value the new `.env` holds, and then set or add the variable in the two `.env` files. It does no harm on releases that lack the feature:

```
CMA_SANDBOX_WORKSPACE_KEEP=0
```